# Worked Example: Re-enabling a Key and Checking Tag Values in the Beta Organization API

An administrator has two jobs to do with the Claude API's beta Organization API: turn a disabled API key back on, and check a list of proposed tag values before using them.

**Part 1: the disabled key.** Three calls are involved.

```
GET  /v1/organizations/me
GET  /v1/organizations/api_keys
POST /v1/organizations/api_keys/{api_key_id}/enable
```

The first, Get Current Organization, retrieves information about the organization tied to the authenticated API key, which shows the administrator which organization is in play. The second is List API Keys. The third, Enable API Key, turns the disabled key on again. The `/enable` suffix matters, because `POST /v1/organizations/api_keys/{api_key_id}` without it is Update API Key, a separate endpoint.

**Part 2: the tag values.** A valid tag value is a string of 1 to 256 characters. It has no whitespace at the start or end, no `anthropic:` prefix in any letter case, and no control, line-break, invisible or blank-looking characters. A value that breaks these rules produces the `invalid_tag_value` error with HTTP status 400.

| Proposed value | Outcome |
|---|---|
| `"research"` | Meets every rule |
| `""` | Rejected: shorter than 1 character |
| `" research"` | Rejected: leading whitespace |
| `"Anthropic:ops"` | Rejected: the prefix is barred in any letter case |
| A 300-character string | Rejected: longer than 256 characters |
| Two lines of text | Rejected: contains a line break |

One non-string value is allowed on a project's tags: `null`, which removes a key's value.